**Where an MCP tool is better than a resource**

A tool is the model-controlled primitive of the Model Context Protocol (MCP): Claude decides when to call it. A resource, by contrast, is data that the host reads by URI. According to the reference on resources and prompts in the `build-mcp-server` skill, part of Anthropic's `mcp-server-dev` plugin, a tool is the better choice in three cases: when the operation has side effects, when the result depends on parameters Claude chooses, and when Claude, and not the host UI, should decide when to pull the data in.